**Q: Our compliance scanner flags S3 config drift, and I want its baseline to match what the EFS template builds. Versioning, ACLs, public access, Object Lock: which way is each set?**

The setup file for customer-owned storage in Enterprise Frontier Safeguards (EFS, in beta) configures the Amazon S3 bucket like this:

- Versioning is on.
- Public access is blocked.
- ACLs are off, through `BucketOwnerEnforced`.
- S3 Object Lock is off.
- Default encryption uses the bucket's KMS key.

Object Lock being off is the file's intended setting, so record it that way in your baseline. One usage rule belongs beside those settings: don't use this same bucket for Enterprise Frontier Safeguards on Amazon Bedrock.